Jonas, a data engineer, patches the message-streaming code in Anthropic's Ruby SDK and looks for a place to put his test. He finds test files that already exist for each API resource and assumes his case belongs in one of them.

Those files have a narrower job. According to the anthropic-sdk-ruby `CLAUDE.md`, the generated resource tests only check shapes against the mock API server. Behaviour tests for patches in `resources/*` therefore go in hand-written files. The guide's example is `test/anthropic/resources/messages/streaming_test.rb` and its `beta/` twin.

Jonas adds his case to `streaming_test.rb` and, because his patch touches code shared with the beta path, to the `beta/` twin too. He can run one file at a time with `bundle exec rake test TEST=test/anthropic/…_test.rb`.